**Q: We have a corporate template. Will Claude for PowerPoint stick to it, and can I skip the brand check if it does?**

Claude for PowerPoint respects your template, but don't skip the check if the template is complex or heavily customized. Claude reads the slide master (the slide that defines the shared design of the deck), the layouts, the fonts and the color scheme, and it uses them consistently in its output. With complex or heavily customized templates, always verify that the result matches your organization's brand guidelines before you treat the slides as finished.